**What format does an MCP group's founding document take?**

Anyone writing down the mission, scope, leadership, membership and operations of a Model Context Protocol (MCP) community group works from a prescribed format. Working groups and interest groups alike need a charter, and neither kind is free to design its own layout for it. The format they all have to follow is the official MCP group charter template, which was adopted by the Specification Enhancement Proposal SEP-2149.